`examples/run1-webshop/references-card-declines.md` is a file in Anthropic's GitHub repository anthropics/oncall-kit. It is a fictional example artifact: a triage reference for card declines, written for the checkout on-call of a made-up web shop. The file shows what Phase 1 of oncall-setup, the Mine step that works through past incidents, produces as a draft. Its header comment says it was drafted from 14 incidents dated 2026-04 to 2026-06. The incident IDs, team handles and figures in it are sample data and describe no real company.